An online group-greeting-card service gathers coworkers' messages before a card is delivered. The developer's draft prompt separates the messages with rows of dashes and tacks the banned topics on at the end, and even the developer has trouble seeing where one piece stops.

Anthropic's batch content moderation prompt for the Claude API uses XML-like tags for this. A `<messages>` block holds one `<message id={idx}>{msg}</message>` element per message, separated by newlines. A `<categories>` block holds one unsafe category per line. In Python:

```python
unsafe_category_str = "\n".join(unsafe_categories)
messages_str = "\n".join(
    [f"<message id={idx}>{msg}</message>" for idx, msg in enumerate(messages)]
)
inputs = f"""Messages:
<messages>
{messages_str}
</messages>

Unsafe Categories:
<categories>
{unsafe_category_str}
</categories>"""
```

This text forms the middle of the prompt sent to `claude-haiku-4-5-20251001`, followed by the JSON response format. The `id` values let the reply name each flagged message by position.